Code that handles a Workload Identity Federation exchange on Claude Platform by hand needs to know what to send next, how long it lasts and what was granted. The credential is a short-lived string beginning `sk-ant-oat01-...`, found in `access_token` and sent as `Authorization: Bearer <token>`. Its remaining lifetime arrives as whole seconds in `expires_in`. The OAuth scope from the matched rule appears in `scope`, while `token_type` reads `Bearer` every time. All four come in the RFC 6749 §5.1 token response from `POST /v1/oauth/token`.